**Tool input serialization across Claude model versions**

Tool input, in Claude API tool use, is the set of arguments that Claude supplies as JSON when it calls a tool. Its serialized text is not uniform across model versions: Unicode characters and forward slashes can be escaped differently by one version than by another. The Python lines below show two spellings that decode to one value. Applications should parse the input with `json.loads()` or `JSON.parse()` and never match on the raw text.

```python
import json

plain = '{"city": "Zürich"}'
escaped = r'{"city": "Z\u00fcrich"}'

print(plain == escaped)                          # False
print(json.loads(plain) == json.loads(escaped))  # True
```